A volunteer contributor to the Anthropic C# SDK notices that some callers assemble requests the Claude API refuses. She wonders whether her adapter should quietly move or combine the offending pieces so the call goes through.

The CLAUDE.md contributor guide in the anthropics/anthropic-sdk-csharp repository says no. Contributors should not hoist, merge, reorder or drop parts of a request the caller built. Her adapter should map the inputs as-is and let the API reject what it doesn't support. The caller then gets an actionable 400 error instead of a request whose meaning silently changed.

One kind of change is allowed. The platform adaptation handlers translate protocol, putting `model` into the URL and `anthropic_version`/`anthropic_beta` into the body. The guide counts that translation as mapping, not rewriting.